Turning Slack messages into versioned, human-approved changes to an agent is the job of a pattern that ABC Legal built on Claude Managed Agents. It is applied only where people grade an agent's output. The majority of the legal document delivery company's fleet consists of ungraded single-task runners, which operate without it. Where feedback is graded, three separate agents divide the work while sharing a workspace, environment and credential vault on differing schedules. Anthropic's August 17, 2026 story calls this a three-role architecture and names the roles Initial Agent, Harvester and Tuner.